**Q: All I have is an Admin API key for our Claude Console organization. I assumed the Activity Feed needs a Compliance Access Key. Am I locked out?**

No. The shared Activity Feed in the Compliance API supports both key types. You can retrieve, filter, and paginate it with either a Compliance Access Key or an Admin API key, provided the key carries the `read:compliance_activities` scope and the Compliance API is enabled for your organization.

Call `GET /v1/compliance/activities` on `https://api.anthropic.com`, with the key in `x-api-key` and an available version such as `2026-10-21` in `anthropic-version`. The JSON response has `data` (an array of `Activity` records), `has_more`, `first_id`, and `last_id`. A Compliance Access Key does become necessary for content such as chats, files, projects, and session transcripts, which is Claude Enterprise data only.